Results returned by Claude's web search tool are counted as input tokens on the Claude API. The counting applies in two situations. It happens within a single turn while Claude goes on searching, and it happens again in later turns of the conversation. These token costs are separate from the fee charged for each search.